A design for a toy for girls aged 8–11 will look very different from a dashboard for financial analysts, because a subject's industry, subject matter, materials and vernacular are where distinctive visual choices come from. If a brief leaves the product or subject unnamed, Claude is instructed to work it out before any design work, offer a single concrete subject with an audience and a primary job, treat remembered client preferences or context as hints, and get the client's confirmation. That instruction and the toy example belong to the frontend-design skill in anthropics/claude-plugins-official.